A developer building a podcast show-notes generator in TypeScript has a Claude Managed Agents session that writes drafts as files. A session is one run of a stored agent, with a container as its workspace. His workaround so far has been asking the agent to paste file names into its replies, and he would rather fetch the list directly.

The Anthropic SDK can list a session's files with `client.beta.files.list`, filtered by `scope_id` set to the session's ID. The call needs the Managed Agents beta header passed explicitly through `betas`:

```typescript
const files = await client.beta.files.list({
  scope_id: session.id,
  betas: ["managed-agents-2026-04-01"],
});
```

The `betas` line is required because Managed Agents is in beta, the `scope_id` filter depends on `managed-agents-2026-04-01`, and `client.beta.files` does not add that header automatically.